Authentication events, chats, file actions, project activity, administrative activity, and platform activity from across an organization are all recorded in one place in Anthropic's Compliance API. A developer who wants to see the latest of these events reads them from the start of the results, since they are sorted newest first. That record is called the Activity Feed, and a GET request to `https://api.anthropic.com/v1/compliance/activities` queries it.